**"Determine Study Design" in the clinical-trial-protocol skill**

"Determine Study Design" is a task in Step 4 of the clinical-trial-protocol skill (Anthropic's life-sciences repository), carried out before a trial is sized. It settles two questions from Section 4 of the protocol: randomized controlled trial (RCT) versus single-arm, and superiority versus non-inferiority. The skill defines superiority as showing the intervention is better than control and non-inferiority as showing it is not worse than control. Superiority is the default. For non-inferiority designs, Claude is told not to run the calculator, which has no option for a non-inferiority margin.